A script that holds a setup token and works with a Claude Enterprise MCP tunnel's certificate authorities (CAs) directly has one mandatory header to send. The header name is `anthropic-beta` and its value is `mcp-tunnels-2026-06-22`, written in full as `anthropic-beta: mcp-tunnels-2026-06-22`. The service being called is the same beta API through which the setup component adds its CA, known as the tunnel certificate API.